Three blues, one grey and white make up the whole default fill scheme, with no green, yellow, orange or multiple accent colors. Dark blue `#1F4E79` with white bold text goes on section headers, and light blue `#D9E1F2` with black bold text on sub-headers and column headers. Medium blue `#BDD7EE` with black bold font marks output rows like enterprise value and per-share value. Inputs get light grey `#F2F2F2` (or white) with blue font, and calculated cells stay white. A user's template or stated color preference always wins over this palette from the dcf-model skill in Anthropic's anthropics/financial-services repository.